**Q: I thought that once a Claude Code session used up its web searches, they were gone until I started over. Is that still true?**

Not on Claude Code v2.1.290 or later. In those versions, an interactive terminal session's limit on WebSearch calls refills at about 100 calls per hour, so you can wait and then keep searching in the same conversation.

The rate is adjustable. Set the `CLAUDE_CODE_WEB_SEARCH_REFILLS_PER_HOUR` environment variable to a number of calls per hour:

```bash
export CLAUDE_CODE_WEB_SEARCH_REFILLS_PER_HOUR=50
```

That example sets the refill to 50 calls per hour. The cap itself, 200 calls for an interactive terminal session, is raised with a separate variable, `CLAUDE_CODE_MAX_WEB_SEARCHES_PER_SESSION`.